**We'd love our internal writing-style plugin to come back as `contained`. What does it take?**

Think of `contained` as what remains after two exclusions. In the Claude Enterprise Plugins API, a version's `reach` (how far it extends on members' machines and beyond) is `contained` only if the version is not `remote` and not `privileged`.

Avoiding `remote` means declaring no MCP server, CLI, or equivalent. Avoiding `privileged` means no file meets a privileged condition, such as a hook, a monitor, an LSP server, a workflow, app settings, pre-approved tools in frontmatter, or shell-command syntax in a skill or command. The typical `contained` plugin holds nothing but skills, commands and agents.

Doubt counts against you: when the server can't rule out one of those conditions, a non-`remote` version is rated `privileged`.